**Q: Our identity provider signs ID tokens with ES256. Does the Claude apps gateway need to be told?**

Yes. The Claude apps gateway expects one particular signing algorithm on the id_token, the identity token your provider issues when a developer signs in, and by default it expects `RS256`. For a provider that signs with ES256, PS256, or EdDSA, name the algorithm with `id_token_signed_response_alg` in the `oidc` block of `gateway.yaml`:

```yaml
oidc:
  id_token_signed_response_alg: ES256
```

The key is optional, so a deployment whose provider signs with `RS256` can omit it. The gateway reads `gateway.yaml` once at startup, so restart it after the edit.